Staff at a hotel group get two messages each time their Claude allowance is raised: one from the company's intranet app and one email from Anthropic. The app's maintainer wants to keep only the intranet notice.

By default, Anthropic emails a member when their spend limit increase request is approved or denied. The Spend Limits API, available to Claude Enterprise organizations only, turns that email off for a given call through `suppress_notification`. An approval in the Python SDK looks like this:

```python
import anthropic

client = anthropic.Anthropic()

increase_request = client.beta.organization.spend_limits.increase_requests.approve(
    "slir_01AbCdEfGhIjKlMnOpQrSt", amount="75000", suppress_notification=True
)
print(increase_request.status)
```

The first argument is the request ID, and `amount` is the new per-user limit as a string in minor currency units, so `"75000"` means $750.00 in USD. Approving needs an Enterprise Admin API key with `write:spend_limits`.